Model choice comes first when Claude inference on Microsoft Foundry must remain in the United States. Claude Opus 5.6 is out, since it runs only under the Hosted on Anthropic option; pick a model hosted on Azure, which is also what any Azure hosting need calls for. With an Azure-hosted deployment, set **Region scope** to **Data Zone**. The result is the deployment type named US Data Zone Standard.